Developers who want an AI coding agent to work with Apollo GraphQL tools and technologies can find a plugin for that purpose in the Claude plugin marketplace. Its listing presents it as a set of Apollo GraphQL agent skills for Claude Code and sums it up in the line "Agent skills for AI coding agents working with Apollo GraphQL tools and technologies." The plugin's name is Apollo Skills.